**Q: TypeScript example for a multi-turn chat that doesn't re-upload the history every time?**

Use a message thread, a beta feature of the Claude Messages API in which the server holds the conversation for a short time. The helper in `@anthropic-ai/sdk` 1.2.0 or later is built once with `client.beta.messages.thread({...})`, and every turn goes through `await thread.send(...)`:

```typescript
import Anthropic from "@anthropic-ai/sdk";

const client = new Anthropic();

const thread = client.beta.messages.thread({
  model: "claude-opus-5-6",
  max_tokens: 16000,
  system: "You are a support agent for Acme. Keep replies short.",
});

await thread.send({ role: "user", content: "Hi! I have a question about an order." });
const reply = await thread.send({ role: "user", content: "How long does standard shipping take?" });
```

The opening turn creates the thread and later ones continue it. The helper supplies the beta header and drops `system` from continue requests.